`userPrompts` and `toolDetails` are content capture categories of `otlpContentCapture` in Claude Desktop on third-party (3P), and each leaves its own trace when stored logs are searched for the test prompt `Run this command: echo laptop1-capture-check`:

```bash
grep -rohE '(prompt|tool_input)"[^}]*laptop1-capture-check' \
  /var/log/claude-otlp | sort -u
```

With `userPrompts` on, the output has a line that starts with `prompt`. With `toolDetails` on, it has a line that starts with `tool_input`.